**Quick check: does `/v1/agents` fall under the same ZDR and HIPAA terms as `/v1/sessions`?**

Yes. The data handling terms for Managed Agents memory (memory stores, a beta feature that gives agents memory across sessions) name three applicable endpoints:

- `/v1/agents`
- `/v1/sessions`
- `/v1/environments`

All three share one status. For HIPAA, they are not eligible, which is true of every Managed Agents sub-feature. For zero data retention (ZDR), they are also not eligible, with a single exception for self-hosted Managed Agents under Legacy ZDR. Keep in mind too that sessions are stateful resources, so a session's transcript stays in place until you delete it.